**What can go missing in an async tool loop, and how to keep it**

With async tools on the Claude Messages API, the application runs slow work, tracks the running calls and sends each result when it's ready. The API reads a call's state only from the conversation. Anyone modifying the sample Python async tool loop should know four things that can disappear.

**The running work.** If the last of the client's 10 retries fails, or the SDK doesn't retry the error, the loop ends and its `finally` block stops every running job. When the work has to outlast that, catch overload and connection errors, then resend with a delay and a limit while calls are running. Wrapping the SDK in a retry loop is normally discouraged, but protecting running work is the exception.

**A skipped progress update's output.** Once updates are added, `add_results`, which writes results into `messages`, may skip one. Keep the output and send no request. Decide only after `add_response` has stored Claude's response. While a wait call is held unanswered, that response isn't stored, and `last_results` still has the results from before it.

**Thinking blocks in the conversation.** A response can contain them, so `messages` needs each response's whole `content`. The sample stores it that way.

**Text on the user's screen.** Storing and displaying are separate steps. The sample prints only `text` blocks, so text that comes back as a `thinking` block is saved in `messages` but never shown.